**Q: Our cluster may be exposed and we archived the affected MCP tunnel. Another tunnel is on a release older than 3.0.0. Can I check it myself and revoke any certificate that looks strange?**

**A:** No. For a Claude Enterprise MCP tunnel on a release before 3.0.0, ask your Anthropic account team for the check, and don't revoke any certificate until then.

First confirm that this check is required. After archiving, you check each tunnel before continuing when a cluster or host could be exposed and the compromised tunnel's page showed either "Use connect tokens for this tunnel" or a **Beta token**. A possibly compromised Owner's account also calls for the check, once that account is secured.